**Sending one workspace's spans to several collectors**

Spans from a single Claude API workspace can reach more than one OpenTelemetry collector, because each enabled destination covering that workspace receives them. If two enabled destinations both cover a workspace, both get its spans. Each one belongs to the organization and carries its own OTLP/HTTP endpoint, its own request headers that accompany all deliveries, its own setting for span contents, and its own workspace coverage. The resource that bundles these settings is called a telemetry destination, type name `TelemetryDestination`.